**Q: My values file has the new Secret name, so that settles it? Helm install, Claude Enterprise MCP tunnel, new connect token.**

A: Check the pods themselves before moving on. This command prints the connect token Secret that each pod reads, taken from the `TUNNEL_TOKEN` environment variable's Secret reference:

```bash
kubectl -n mcp-tunnel get pods -l app.kubernetes.io/instance=mcp-tunnel,app.kubernetes.io/component=gateway \
  -o jsonpath='{..env[?(@.name=="TUNNEL_TOKEN")].valueFrom.secretKeyRef.name}'
```

Continue only when the output contains the new Secret's name and nothing else. Any other name means you should stop there. Run the check after applying the change, once no old pod is left and each new pod is Ready. Replace `mcp-tunnel` with your install name if it differs.